Short in form, about the Claude API, and intended for Claude as its reader: one Claude Platform resource matches all three descriptions. A developer who wants Claude to take in a brief guide to the API can use the page at https://platform.claude.com/docs/en/claude_api_primer. The name of this concise guide is "API primer for Claude ingestion".